**Q: I'm about to run the Claude Security plugin's configuration audit for the first time. What evidence will back up its findings, what kind of fix does it suggest, and will it look things up online?**

The Configuration Interaction Audit, stage 3 of the attack-surface-analysis skill in the Claude Security plugin for Claude Code, gives Claude a rule on each point. Every finding has to be proven with a recorded trace. Proposed fixes should reject inconsistent configurations at load, so the program refuses the bad combination of options when it reads its configuration. On network access the instruction is absolute: "Never reach out to the internet for any reason."